A model reviewer is checking a forecast in which every row repeats a long conditional formula to choose among three scenarios. Tracing a single revenue cell takes him several minutes, and there are dozens more.

The dcf-model skill in Anthropic's financial-services repository tells Claude to avoid that pattern in discounted cash flow (DCF) models. Projection rows should reference a consolidation column, such as one labeled "Selected Case", that pulls its values from the Bear, Base and Bull scenario blocks.

```
Use: =E29*(1+$E$10)
Not: =E29*(1+IF($B$6=1,$B$10,IF($B$6=2,$C$10,$D$10)))
```

In the first formula, `$E$10` is the consolidation column's cell for Year 1 growth. The second scatters nested IF logic into the projection row itself. According to the skill, the first approach "is cleaner, easier to audit, and prevents formula errors by centralizing the scenario logic."